The social-content-engine skill in Anthropic's small-business plugin sets a fixed order for Canva generation. Claude builds the calendar, inventories every autofill field slot by slot, uploads missing product images, and confirms all field values with the owner. Only then does it generate the designs in parallel, with every field pre-populated. The failure mode that the skill warns against is firing all `POST /autofills` calls right after building the calendar.